**Anatomy of a two-way Claude Code channel**

A channel is an MCP server that pushes outside events, such as chat messages or webhooks, into a Claude Code session. Claude Code spawns it as a subprocess on the same machine and talks to it over stdio. Channels are in research preview, and Team and Enterprise organizations must explicitly enable them.

What a channel can do is announced in the `Server` constructor from the `@modelcontextprotocol/sdk` package. This TypeScript constructor describes a two-way channel with permission relay, the feature that forwards tool approval prompts so that someone can answer them remotely:

```ts
import { Server } from '@modelcontextprotocol/sdk/server/index.js'

const mcp = new Server(
  { name: 'webhook', version: '0.0.1' },
  {
    capabilities: {
      experimental: {
        'claude/channel': {},
        'claude/channel/permission': {},
      },
      tools: {},
    },
  },
)
```

Each of the three keys has one job. `claude/channel` makes Claude Code register the notification listener that receives the server's events. `claude/channel/permission` is the opt-in for permission relay. `tools` is what allows Claude to discover the reply tool. The nesting differs between them: both channel keys live inside `experimental`, and `tools` is a direct child of `capabilities`.

The last two keys correspond to two separate routes out of the session, each with its own caller. A conversational answer leaves through the `reply` tool handler, which Claude invokes as a tool call. An approval prompt leaves through a notification handler for `notifications/claude/channel/permission_request`, registered with a schema named `PermissionRequestSchema`. Claude never invokes that second handler. Claude Code does, at the moment a permission dialog opens, passing `request_id`, `tool_name`, `description` and `input_preview`.